Moving workloads a few at a time is a supported way to leave an existing Anthropic organization, with no single switchover date. While the migration lasts, the old organization goes on handling requests and is billed as it was before, separately from the new one. This works because the organization created by Claude Platform on AWS sign-up doesn't depend on the old one, so both can run side by side.